**Q: My join call in a Zoom Video SDK macOS app fails right away. That's usually a Mac permission or device problem, isn't it?**

The Video SDK macOS 5-Minute Preflight Runbook in the partner-built Zoom plugin for Claude points somewhere else. In its decision tree, a join that fails immediately indicates an invalid or expired token or a session field mismatch. Permission and device problems are listed under a different symptom, stuck media state.

Examine the session JWT (JSON Web Token) that your backend generates and confirm that it is valid and has not expired. Then check the session fields that the runbook says must be resolved before joining: `sessionName`, `userName` and role type.